**The companies available for briefings in the guided demo**

Three fictional companies are available to the briefing agent in the Python guided demo of Anthropic's `anthropics/agent-sdk-workshop` repository. The high-growth, not-yet-profitable mid-market fintech is Tinplate Merchant Systems. The mature public company with slowing growth is Bucklefern Commerce Holdings. The supply chain software company that recently changed leadership is Ironvane Freight Systems. Their data is stored in JSON files matching `mock_data/*.json`, which stay unedited throughout the demo.